**Worked example: from configuration to fix tasks with StackHawk HawkScan**

Consider a developer who works in Claude Code and wants a coding agent to deal with security findings in an application. This example follows the developer through the capabilities of StackHawk HawkScan, as the plugin's Claude marketplace listing describes them.

1. **Finding the plugin.** The developer looks up StackHawk HawkScan at claude.com/marketplace/plugins/stackhawk-hawkscan. The listing presents it as a way to set up HawkScan, run it and make sense of its DAST (dynamic application security testing) results, all within Claude Code.

2. **Producing a configuration.** With the plugin installed, the developer has it generate a config. The file that it writes is called `stackhawk.yml`.

3. **Running the scan.** Two routes are open at this step, because the plugin "runs scans via CLI or Docker." The developer can have the HawkScan scan go through the command-line interface or through Docker.

4. **Turning findings into work.** Suppose that the scan reports several security findings. The plugin converts them into fix tasks and prioritizes those tasks, and the intended recipient is the developer's coding agent.

At the end of these steps the developer has a generated `stackhawk.yml`, the results of a HawkScan scan, and a prioritized set of fix tasks for the coding agent to work on.